**Q: I figured a hard word limit would push a Clinical Trial Forecast report into terse fragments, with the statistics crammed into parentheses. Is that what the prompt asks for?**

A: It asks for the opposite. The `condense_part.md` prompt in Anthropic's Clinical Trial Forecast skill (anthropics/life-sciences) has Claude compress prose into bullets, but each bullet is one full sentence of 18 to 30 words. Numbers keep their conditions and citations. Compressing sentences into fragments or parenthetical number stacks is forbidden. The prompt sets a layout rule too: every list item goes on its own line, with a blank line before the list. Its stated reason is that an inline run written as " - item - item" does not render.